**I use Claude a lot for work and hobbies. Does Anthropic look at my interview answers alongside how I actually use Claude?**

It may, through summaries. For Anthropic Interviewer sessions completed on or after September 29, 2026, Anthropic may combine your interview responses with aggregated, privacy-preserving summaries of your Claude usage data. The goal is to understand how the perspectives that participants share relate to the ways people use Claude. Automated techniques perform this analysis by grouping related responses together. Anthropic Interviewer is the research survey tool that runs on consumer products such as Claude Free, Pro, and Max; sessions finished at other times are covered by a separate Anthropic Privacy Center article.